An agency builds storefront assistants for several clients, each at a different stage. A florist has nothing yet, a luggage brand wants one more capability, a comedy club has no tests, and a cruise line arrived with an assistant that already serves travelers.

The Claude Code plugin that ships with Claude for commerce, Anthropic's open-source blueprint for shopping and merchant agents, has a command for each case:

| Client | Need | Command |
| --- | --- | --- |
| Florist | A new agent | `/scaffold-commerce-agent` |
| Luggage brand | One more flow | `/add-commerce-flow` |
| Comedy club | An eval suite (automated test cases) | `/author-commerce-evals` |
| Cruise line | A review of an agent it already runs | `/review-commerce-agent` |

Taken together, the four commands cover the path from nothing to a tested agent. The plugin uses the cloned blueprint repository as its reference while building against each client's own systems.